The Model Context Protocol (MCP), an open standard for connecting large language models with external systems, was designed on the basis of the popular Language Server Protocol. Its creators, David Soria Parra and Justin Spahr-Summers, open-sourced it in November 2024 with Anthropic's support. Anthropic's stated reason for the open-source release was to ensure that the entire AI ecosystem could benefit.